Someone who wants to look at a PDF, add annotations to it, and sign it while working with Claude can find a plugin for that purpose on the Claude marketplace. It presents the document in a live interactive viewer, where the viewing, annotating and signing happen. The plugin is called PDF Viewer, and its listing is at claude.com/marketplace/plugins/pdf-viewer.